**Q: A single Claude Code hook configuration can hold several checks, even two on the same event, right?**

Right. "Common Hook Patterns", a reference in Anthropic's plugin-dev plugin, combines several patterns in one configuration and says this provides multi-layered protection and automation. Its example has two `PreToolUse` prompt hooks: matcher `"Write|Edit"` for file write safety and matcher `"Bash"` for command safety. A `Stop` prompt hook verifies that tests ran and the build succeeded, and a `SessionStart` command hook runs load-context.sh.

```json
{
  "PreToolUse": [
    {
      "matcher": "Write|Edit",
      "hooks": [
        {"type": "prompt", "prompt": "Validate file write safety"}
      ]
    },
    {
      "matcher": "Bash",
      "hooks": [
        {"type": "prompt", "prompt": "Validate bash command safety"}
      ]
    }
  ],
  "Stop": [
    {
      "matcher": "*",
      "hooks": [
        {"type": "prompt", "prompt": "Verify tests run and build succeeded"}
      ]
    }
  ],
  "SessionStart": [
    {
      "matcher": "*",
      "hooks": [
        {"type": "command", "command": "bash ${CLAUDE_PLUGIN_ROOT}/scripts/load-context.sh"}
      ]
    }
  ]
}
```